An ad operations analyst wants a rule that applies only to placements in one state, so he puts `state` in the violation condition, and the validator calls it an unknown field. In the JSON rule language of the Claude Cookbook guide "Content policy enforcement with Claude", a rule has an `id`, an `action` such as `block`, and a `when` condition that describes the violation. It can also have a `scope` that says where the rule applies. `state` is a placement context key, not a field extracted from the content, so it belongs in `scope`:

```json
{
  "id": "nj_gambling_example",
  "action": "block",
  "scope": {"field": "state", "op": "eq", "value": "NJ"},
  "when": {"field": "ad_category", "op": "eq", "value": "gambling"}
}
```

The rule above is only an illustration of the shape. The Python function `validate_document` rejects `state` when it appears in `when`.